A museum's IT coordinator pulls a report of Slack channels where Claude has been arranged and gets back far fewer entries than the sidebar in Slack shows. He suspects the report is broken.

It is working as designed. The List Slack Channels endpoint for Claude Tag, in beta in the Claude API, returns only the channels that are set up for Claude Tag, and only for one Slack workspace per request:

```
GET /v1/organizations/claude_tag/slack_channels
```

Results are ordered by `created_at`, newest first, so the most recent entries sit at the top of his report. Any channel that has not been set up is absent from the list. The complete list of a workspace's channels is held by Slack, so if the coordinator wants to see which channels are missing, he has to compare this response against the list Slack keeps.